`anthropic_beta_external_storage` is a resource in the Anthropic Terraform provider, which is in public beta and is installed from the source address `anthropics/anthropic`. The resource represents a storage bucket that lives in an organization's own cloud account. Anthropic writes inference data to that bucket, and it does so from each workspace to which the storage is attached.